**My S3 bucket passed activation, so why is the attach refused?**

*I thought activation was the only check. We activated our Amazon S3 bucket for Enterprise Frontier Safeguards customer-owned storage, then a teammate swapped its default encryption key before any workspace used it. Now attaching it fails.*

Activation isn't the last check. Anthropic verifies the bucket once more when you attach it to a workspace. For an Amazon S3 bucket that no workspace uses yet, a default encryption key that changed after activation causes Anthropic to refuse the attach.

If you built the IAM roles with your own tooling and want the new key, the supported route in Enterprise Frontier Safeguards (beta) starts with deleting the External Storage, the Admin API's registration of your bucket, and ends with registering and activating the bucket again.